An esports coaching app has a tournament organizer waiting to start, and the release engineer is refreshing the company's storage bucket with a finger on the traffic switch. At 14:02 the first new object shows up.

The switch should stay off until 14:12. During verification of Enterprise Frontier Safeguards (EFS) on Claude Platform, a platform that holds the bucket sends harmless test requests with the customer's user profile ID through the workspace with EFS on, and new objects under `slab/` or `safeguards-data/slab/` show that the setup works. Real traffic begins only after a further 10 minutes. The clock starts at the first new object, so a release checklist should record when that object appeared and count from that time, whatever time the test requests were sent.